`meetingsdk-auth-endpoint-sample` is an official Zoom repository that generates JWT (JSON Web Token) signatures for the Zoom Meeting SDK. The Zoom Video SDK has its own counterpart, `videosdk-auth-endpoint-sample`, which generates Video SDK JWT signatures. The Zoom plugin in Anthropic's knowledge-work-plugins repository lists each one under its own SDK, with 124 stars recorded for the Meeting SDK sample and 23 stars for the Video SDK sample.